With the verified Claude Code release binary saved at `../claude` and an empty image repository waiting in her Google Cloud project, a startup's only backend developer, Chloe, needs to package the gateway and upload it.

The Claude Gateway Terraform (Cloud Run) example in the anthropics/claude-code repository leaves this step to the user, since Terraform creates the Artifact Registry repo but does not build or push. Chloe first configures Docker authentication for the registry host, then builds for `linux/amd64` from `../Dockerfile`, and pushes:

```bash
gcloud auth configure-docker us-east5-docker.pkg.dev --quiet
docker build --platform=linux/amd64 --provenance=false \
  -f ../Dockerfile -t "us-east5-docker.pkg.dev/<project>/claude-gateway/gateway:${VERSION}" ..
docker push "us-east5-docker.pkg.dev/<project>/claude-gateway/gateway:${VERSION}"
```

She replaces `<project>` with her own project. `${VERSION}` is the Claude Code release version read earlier from the releases site's `/latest`. With the image pushed, she sets `image_tag` in `terraform.tfvars` and runs the full `terraform apply`.